**If I'm speaking publicly on behalf of the k12-teacher-skills project, the conduct rules still apply to me, correct?**

Yes. The Code of Conduct of Anthropic's anthropics/k12-teacher-skills repository applies when an individual is representing the project in public spaces. Its reach starts with all project spaces, which it describes as including issues, pull requests, discussions, and any other communication channels associated with the project. So a comment on an issue, a review on a pull request, a post in a discussion and a public appearance as a representative of the project all fall within its scope.